# Which `ToolAnnotations` hints should a tool set? (Python Agent SDK)

`ToolAnnotations` describes how a custom tool behaves and goes into the `annotations` argument of the `tool()` decorator from `claude_agent_sdk`. No field is required, so the practical question is where the defaults misdescribe the tool. Four questions settle it.

**Does the tool change its environment?** If it never does, set `readOnlyHint=True`. The default is `False`.

**If it does make changes, can they be destructive?** `destructiveHint` defaults to `True`, which says the tool may perform destructive updates. The field carries meaning only while `readOnlyHint` is `False`.

**Is a repeated call harmless?** Set `idempotentHint=True` when calling again with identical arguments adds no further effect. It defaults to `False`, and like `destructiveHint` it matters only when `readOnlyHint` is `False`.

**Does the tool reach outside entities?** `openWorldHint` is `True` by default, which fits something like web search. A tool with a closed domain, such as a memory tool, sets it to `False`.

Separately, `title` supplies a human-readable title and is `None` unless set.

A web search tool answers "no" to the first question and "yes" to the last, and the middle two don't apply to it:

```python
from claude_agent_sdk import tool, ToolAnnotations
from typing import Any


@tool(
    "search",
    "Search the web",
    {"query": str},
    annotations=ToolAnnotations(readOnlyHint=True, openWorldHint=True),
)
async def search(args: dict[str, Any]) -> dict[str, Any]:
    return {"content": [{"type": "text", "text": f"Results for: {args['query']}"}]}
```

These values are hints only. A client shouldn't rely on `readOnlyHint`, or on any other annotation, when it makes a security decision.